The default HTTP client of the Anthropic Go SDK waits at most 10 minutes for response headers from the Claude API, and setting `option.WithRequestTimeout()` doesn't lift that ceiling. A longer wait needs a second option next to the timeout: `option.WithHTTPClient()`, given a client of your own such as `&http.Client{}`.

```go
client := anthropic.NewClient(
	option.WithRequestTimeout(30*time.Minute),
	option.WithHTTPClient(&http.Client{}),
)
```